**PHP can't find MessageAccumulator**

*A newcomer, slightly sheepish:* I wrote `use Anthropic\Messages\MessageAccumulator;` because my other Claude streaming imports start that way. It doesn't resolve. Is the class missing from the Anthropic PHP SDK?

*Answer:* It exists under a different namespace. `MessageAccumulator`, the helper that assembles stream events into the complete message, is in `Anthropic\Lib\Streaming`. The `Anthropic\Messages` namespace holds the non-beta event and delta classes. A file that prints text and also accumulates the message imports from both:

```php
use Anthropic\Lib\Streaming\MessageAccumulator;
use Anthropic\Messages\RawContentBlockDeltaEvent;
use Anthropic\Messages\TextDelta;
```

For streams from `->beta->messages`, the event and delta classes are instead the `Beta`-prefixed ones in `Anthropic\Beta\Messages`.